**Q: In a datapack-builder workbook, every numeric cell gets a dollar sign for consistency, right?**

No. The format consistency checks in the datapack-builder skill, from Anthropic's investment-banking plugin, separate money from counts. Financial data carries $ signs, while operational data, such as stores or employees, must have none. Percentages display as 15.0% rather than 0.15, and negative financial numbers go in parentheses. The same step, 5.2, also verifies layout: headers are bold and left-aligned, numbers are right-aligned, and years are stored as text. Text format is what keeps a year from picking up a comma and showing as 2,024.